The warning `could not determine the organization and workspace` comes from `ant apply`, the `ant` CLI command that creates an agent from a Markdown definition. Against a self-hosted Claude Managed Agents server, the warning appears first, accompanied by a `404` error, and the command goes on to create the agent afterward. For example, `ant apply --yes quickstart-agent.md` prints it when aimed at the Docker Compose stack on `http://127.0.0.1:8400`. On your own server this output is expected.